**A paused run still counts**

Pausing is not the same as ending, at least for workflow runs in Claude Managed Agents (beta). A session may be waiting for input with its only workflow run paused, and an attempt to change the agent's tools or MCP servers will still come back as a 400 error. The rule behind this has two parts that apply together: the status must read `idle`, and every workflow run must be closed. A run that is actively running blocks the agent configuration update in exactly the same way.